Marisol keeps a written procedure for drafting grant reports on claude.ai, and she has been pasting it into her terminal each time she works on her nonprofit's reporting scripts. The pasting is unnecessary if the procedure is a skill, a set of instructions that Claude uses when relevant, enabled for her claude.ai account.

Claude Code loads the skills enabled for an account automatically, with no setup, in Cowork sessions, in cloud sessions, and in terminal sessions signed in with a claude.ai account (terminal syncing requires Claude Code v2.1.273 or later). These synced skills come from three places: skills she creates or turns on in her claude.ai settings, skills her organization provides there, and Anthropic's built-in skills such as `pdf` and `xlsx`. Marisol turns her skill on in claude.ai settings, signs in with `/login`, and restarts Claude Code.